**Q: While looping over `agent.receive_response()`, which parts of each message should I save so that I don't miss the plan?**

Save three parts. The `capture_message_content` helper in the Claude Cookbook chief of staff notebook (September 2025) processes each streamed Claude Agent SDK (Python) message from a plan-mode run (`permission_mode="plan"`) and collects:

1. Text blocks in `msg.content`, appending `block.text` to `plan_content`.
2. Write tool call parameters, with the content going to `write_tool_content` and the file path to `write_tool_paths`.
3. The final `msg.result` attribute, appended to `plan_content` only when it is non-empty.

The helper returns `None` and fills the lists that you pass in, so call it once per message:

```python
async for msg in agent.receive_response():
    capture_message_content(msg, plan_content, write_tool_content, write_tool_paths)
```